Cache invalidation in Claude's prompt caching can be triggered by things other than edits to the cached text. Changing `tool_choice` invalidates the cache. So does a switch in whether images are present, in either direction and at any position in the prompt. After invalidation, a new cache entry must be created. An application that depends on cache hits should also hold the thinking configuration and `output_config.effort` steady across its calls.